**Q: Our bankers, analysts and sales team all want a tear sheet on the same company after its earnings call. How does the S&P Global skill handle the highlights for each group?**

Content Quality Rule 12 of the tear-sheet skill, in the S&P Global plugin in anthropics/financial-services, tells Claude to differentiate earnings highlights by audience, on the reasoning that one call yields different takeaways for different readers. Your equity research analysts should see segment-level performance and whether results beat or missed consensus. The investment banking version should cover margin trajectory and strategic commentary. For Sales/BD, the highlights should be strategic themes that create conversation angles. The rule also says not to reuse the same bullets across tear sheet types, so each document needs its own set.